"When does my next bag of kibble ship?" a customer asks a pet-food subscription app built on Claude Opus 5.6. The app defines a `get_next_shipment` tool, yet some responses arrive as plain text with no lookup behind them. The developer never wrote any setting about tool selection and assumed that supplying a tool was enough.

A Claude API request that leaves out `tool_choice` gets the default, which is the same as sending:

```json
"tool_choice": {"type": "auto"}
```

Under `auto`, Claude decides whether to use a tool at all, and no call is guaranteed. When the app depends on the lookup, its code must inspect each response for a `tool_use` block, the content block that carries a tool call, and send the request again if there is none. Stating the expectation in the prompt also belongs in the fix, since Claude Opus 5.6 rejects the forcing values `any` and `tool` with a 400.